**How does the vendor-agreement-review skill avoid handing me generic market advice?**

Before delivering a review, the skill in Anthropic's commercial-legal plugin has Claude run through a quality checklist, and the first item addresses this directly. It requires that the team's playbook at `~/.claude/plugins/config/claude-for-legal/commercial-legal/CLAUDE.md` "was loaded and quoted — not generic market positions". That file is the practice profile holding the positions your team actually uses on contract terms. The second item on the checklist concerns the order of the work: the deal-breaker must have been checked first.